The monitoring dashboard at a parking-app company alerts on HTTP error statuses. It stayed green all week while the nightly dry run of the Claude Enterprise plugin repository was pointed at a repository that had been deleted.

Marketplace validation in the Plugins API puts content problems in the report rather than in the status code. A repository or archive that cannot be read at all still produces a successful request with `valid: false`. The alert has to inspect the body:

```python
client = anthropic.Anthropic()

report = client.organization.plugin_marketplaces.validate_repository(
    repository_url="https://github.com/example-org/claude-plugins",
)
if not report.valid:
    print(report.manifest_error_code, report.manifest_error, report.total_plugin_count)
```

`manifest_error` and `manifest_error_code` are filled in when nothing could be validated: the source was unreadable, or `marketplace.json` is missing, malformed or over a limit. `total_plugin_count` counts the plugins that `marketplace.json` declares and is `0` when the file could not be read. The example uses the Python SDK.